**Q: I'm on the commercial side and mostly care about money and what happens if something outside our control goes wrong. Does /review-contract in Anthropic's legal plugin go into payment, insurance and force majeure?**

All three are among the 12 clause categories that the review-contract skill in the Legal Productivity Plugin covers at minimum. Under payment terms, its key review points are net terms, late fees, taxes and price escalation. Under insurance, they are coverage requirements, minimums and evidence of coverage. Force majeure, the clause dealing with events beyond the parties' control, is reviewed for scope, notification and termination rights. The skill has Claude compare each clause with your playbook or generic standards and note whether it is present, absent or unusual.